**New workspace or existing workspace: two routes to EFS compared**

Claude Platform lets you apply Enterprise Frontier Safeguards (EFS, in beta) to a workspace as you create it or to one that you already run.

| | New workspace | Existing workspace |
| --- | --- | --- |
| Claude Console page | Workspaces | Data retention, switched from **Organization** to the workspace at the top |
| What you select | **Enterprise Frontier Safeguards**, storage, and a key if you use one | The **Enterprise Frontier Safeguards** card first, storage next, an optional key last, then save |
| Blockers | No bucket under **Sealed Safety Data storage** means the Console can't create it | The Default Workspace can't select EFS, and a workspace handling protected health information (PHI) must not move to it |

Both routes need an Amazon S3 or Google Cloud Storage bucket that has passed **Test setup**. When the bucket can't be selected during creation, check that test. Contact your Anthropic account team if that doesn't help or creation never finishes.

A fresh workspace doesn't escape the storage delay. Until the bucket selection takes effect, Sealed Safety Data (encrypted prompts, responses, and model reasoning) might go to Anthropic-managed storage, even if the organization has Legacy Zero Data Retention (ZDR). Limit traffic to test requests with no sensitive data until 10 minutes after the first new object shows up under `slab/` or `safeguards-data/slab/`. One case differs: for an existing Legacy ZDR workspace receiving its first bucket, Anthropic retains no more data during the wait than it did on Legacy ZDR.

A customer-managed key, chosen under **Encryption key**, is permanent on either route and disables some features. If the workspace already serves traffic, allow up to a day after saving for the key to take effect.